"The tool this model is about to call, the place it's about to connect to, is probably not something you want to happen." Uber CISO (Chief Information Security Officer) Philip Martin offered this as one warning defenders should be able to give a person entering a prompt in an agent harness; another is that the person probably doesn't want to do something. Delivering such warnings means getting as close to that human as possible. In his October 13, 2026 interview with Anthropic, Martin called this number one priority for securing AI systems real-time detection and intervention.